**`allowed_domains` under `limited` networking**

`allowed_domains`, the domain list on a web tool in Claude Managed Agents, has been validated against the environment's `allowed_hosts` since October 7, 2026 when networking is `limited`. Each entry on an enabled web tool must lie within `allowed_hosts`. If one does not, creating the session fails with a 400 error, and so does an update that adds such an entry. Matching is by exact host unless the `allowed_hosts` entry starts with `*.`, which is why `["example.com"]` does not include `docs.example.com`. Either add the host to `allowed_hosts` or drop the entry from `allowed_domains`.